# Questions and answers: claude mcp add-json in Claude Code

**What is the command for?**
It adds an MCP (Model Context Protocol) server to Claude Code from a JSON configuration you already have. The syntax is `claude mcp add-json <name> '<json>'`, and `claude mcp get <name>` verifies the result.

**My configuration is in `server.json`. Must I paste it on the command line?**
On Claude Code v2.1.327 or later, no. Use `-` as the JSON argument and pipe the file in, running this outside a Claude Code session:

```bash
cat server.json | claude mcp add-json <name> -
```

**Can it add a server that runs as a command rather than at a URL?**
Yes. Set `type` to `stdio` and supply `command`, `args` and `env`:

```bash
claude mcp add-json local-weather '{"type":"stdio","command":"/path/to/weather-cli","args":["--api-key","abc123"],"env":{"CACHE_DIR":"/tmp"}}'
```

**I have an OAuth client ID and secret for an HTTP server. Where do they go?**
For pre-configured OAuth credentials, put `clientId` and `callbackPort` in an `oauth` object inside the JSON, and add the `--client-secret` flag to the command:

```bash
claude mcp add-json my-server '{"type":"http","url":"https://mcp.example.com/mcp","oauth":{"clientId":"your-client-id","callbackPort":8080}}' --client-secret
```

**What should I check in the JSON before running the command?**
Two things. The configuration must conform to the MCP server configuration schema, and it must be properly escaped in your shell. The examples above wrap the JSON in single quotes.